**Where Claude Code reads the `spellcheck` setting**

`spellcheck` is the Claude Code setting that turns on underlining of misspelled words in the prompt input. Claude Code reads it from three places only: user settings in `~/.claude/settings.json`, a JSON file passed with the `--settings` flag, and an organization's managed settings. Project-level files are excluded. A `spellcheck` entry in a project's `.claude/settings.json` or `.claude/settings.local.json` is ignored.